A no-code workflow builder shows customers a dropdown of newer Claude models, and its developer wants a badge beside each one that can request several actions in a single reply.

The badge describes parallel tool use on the Claude API, where one response may contain multiple `tool_use` blocks. These version 5.x models support it:

- Fable: `claude-fable-5-2`, `claude-fable-5-1`, `claude-fable-5`
- Mythos: `claude-mythos-5-2`, `claude-mythos-5-1`, `claude-mythos-5`
- Opus: `claude-opus-5-6`, `claude-opus-5-5`, `claude-opus-5`
- Sonnet: `claude-sonnet-5-6`, `claude-sonnet-5-5`, `claude-sonnet-5`
- Haiku: `claude-haiku-5-5`

`claude-mythos-preview` supports it as well. For any of these choices, the builder's runtime must be ready for several calls in one turn. It answers them with one `tool_result` block each, matched by `tool_use_id`, all in the next user message.